A developer building a code review bot on Claude is writing his eval script and starts adding a pricing function so that each result carries a dollar amount.

For the `/claude-api hillclimb` workflow, the run-change-rerun loop against a fixed eval, that function is unnecessary. The eval runner doesn't compute cost at all. It records `model` and `usage` on each `results.jsonl` row, and `cost_usd` is derived afterward from `model` × `usage`, plus `judge_model` × `judge_usage` when present.

Where the derivation happens depends on the setup. When the full report viewer is on disk, it does the calculation. Otherwise `cost_usd` is computed per row at reporting time from current model prices, with cache writes charged at 1.25× the input price. The `$/run` and `spend` figures in the loop's status table come from this derivation. He drops the pricing function and checks that every row logs its token counts.